**When FASTQ downloads from ENA fail**

A researcher reanalyzing a published NCBI GEO dataset with the bio-research plugin (anthropics/knowledge-work-plugins) may find that the raw read files will not download from ENA. According to the plugin's nextflow-development skill, fetching the data straight from SRA may then be necessary. The first step is to build a conda environment named `sra_tools` that pulls its package from bioconda:

```bash
conda create -n sra_tools -c bioconda sra-tools
```

The package this command installs, `sra-tools`, provides the SRA tools used for the direct download.